**Q: Our blog is read by engineers. Does Anthropic's marketing plugin insist on an 8th-grade reading level for everyone?**

No. The plugin's `content-creation` skill recommends an 8th-grade reading level for broad audiences and says to adjust upward for technical ones, so an engineering blog can be pitched higher.

Its other blog advice concerns layout and substance. Paragraphs should be short, at 2-4 sentences, with a subheading every 200-300 words and bullet points or numbered lists to break up the text. Each section should contain at least one data point, example or quote and should put its key information first. The skill also calls for active voice.